**The `fallback` content block (Claude API, beta Messages API)**

`BetaFallbackBlock` is a content block with `type: "fallback"` that can appear in the `content` array of a response from the beta Messages API (`POST /v1/messages`). It marks the position where the output of one model gives way to the output of the next. The block has three fields besides its type: `from` identifies the model whose output ends there, `to` identifies the fallback model that produces the content that follows, and `trigger` records what caused the handover.